Suppose a finance analyst trying the Deal Desk workshop app, from Anthropic's anthropics/cwc-workshops repository, is looking at an expensive sample target and wonders whether any past-deal guidance supports paying a high price.

The seed memory entry `tessaro.md` addresses this. It records the fictitious Tessaro Controls deal, closed in 2024 at 8.9x EV/EBITDA, and ends: "when management retention is contractually locked AND channel overlap is provable in diligence, lean PURSUE even at top-of-range multiple."

The lesson follows from what worked in that deal. The founder stayed 18 months, channel overlap with the platform was real, and cross-sell hit 140% of plan in the first year.

To apply it, the analyst checks two things: whether a contract locks in management, and whether diligence can prove the overlap. Both must hold. If only one does, the lesson's condition isn't met.